**Decision guide: which kind of `tool_result` to send with Claude's async tools**

With async tools on the Messages API, one custom tool call can receive more than one result. The feature works on Claude Opus 4.8 and newer models and needs no beta header of its own. Results differ in when they are sent and in whether they end the call, so two questions settle what to send.

**Is this the `user` message right after the call?** If so, the block is the first result. Otherwise it is a late result, and it reuses the original call's `tool_use_id`.

**Is the work finished?** If it isn't, set `status: "running"`. That makes a running result, which keeps the call open. If it is, send a block without that status. That makes a final result, which ends the call.

The common situations:

- **The tool returns in seconds.** Send an ordinary final result as the first result. This is simpler, because a later result usually costs another request and a response.
- **The tool takes minutes.** Send a running first result right away, such as `{ "type": "tool_result", "tool_use_id": "toolu_01", "content": "Started job 12. The tests are still running.", "status": "running" }`.
- **The job is partway through and you have news.** Send another block for `toolu_01` with `"status": "running"`. A late result that is running is a progress update, and the call remains open.
- **The job is done.** Send `{ "type": "tool_result", "tool_use_id": "toolu_01", "content": "227 passed, 1 failed: test_login" }`, which has no `status` field and ends the call.